**Invariants I2, I3, I10 and I11 in claude-for-legal**

I2, I3, I10 and I11 are marketplace invariants from `claude-plugins-official` that govern plugin names and descriptions, and they apply to `claude-for-legal` as well. I2 forbids duplicate plugin names. I3 requires a `description` of 10–2000 characters without leading or trailing whitespace. I10 bans hidden Unicode, such as zero-width characters and bidi controls, in `name` or `description`. I11 requires `name` to match this pattern:

```
^[a-z0-9][a-z0-9-]{1,63}$
```